Inside an `advisor_20260301` tool definition, `model` selects the advisor: the higher-intelligence model that the executor (the model handling your Claude Messages API request) consults mid-generation. The choice is constrained, because the two models must form a valid pair; `claude-sonnet-5` as executor with `claude-opus-5-6` as advisor is one. Every advisor call is charged at the rates of the model named here. The tool is in beta and needs the header `advisor-tool-2026-03-01`.

```json
{"type": "advisor_20260301", "name": "advisor", "model": "claude-opus-5-6"}
```